While trimming a stylesheet for a camping-gear rental site, a developer deleted a few lines that seemed unimportant. The logo in the sign-in button no longer lines up with the words.

Those lines were the layout of the Claude button, offered with Claude Platform OAuth (a Beta Service that can change and might not be suitable for production). These declarations need to be restored:

```css
.claude-button {
  display: inline-flex;
  align-items: center;
  justify-content: center;
  box-sizing: border-box;
  cursor: pointer;
}
.claude-button svg {
  flex: none;
}
```

The `.claude-button` rule makes the element an inline flex container that centers the logo and the words in both directions, sizes it with `border-box`, and shows a pointer cursor. The logo SVG gets `flex: none`. This excerpt covers layout only; the full button CSS also sets colors, sizes and the font.